**Q: PR Steward keeps failing our test suite because it needs a couple of env vars and a setup script. Where do I configure that?**

Use an organization-shared environment. PR Steward, the Claude feature that pushes commits to pull requests to address review feedback and tries to fix failing checks, gets a setup script, environment variables, or different network access from the environment it runs in. On the **Claude Ship** page in your organization settings, find **Where it runs** and select a **Default environment**.

If one repository needs something different, override the choice there. Open that repository's **Edit** dialog and click **Change** beside **Environment**.